**Q: Why bother writing out a diff file every round of `/claude-api hillclimb`? If an edit flops, I can undo it by hand.**

The file does two jobs. In eval hill-climbing, where you change a Claude app one step at a time and re-score it on a fixed eval, each round's diff is saved as `vN/change.patch`, with `vN` being that round's directory. Having it on disk means the change can be reverted cleanly. It also stands as the round's record of exactly what was altered.

Rounds that introduce something new get a patch as well. If the artifact is brand new, say a system prompt file with no prior version, take the diff against `/dev/null`.